Your customer base is mixed: some qualify for zero data retention (ZDR) and the rest stay on standard data retention. For the Claude models covered by your ZDR terms, their requests have to travel in two groups. If you build on Claude Platform, Claude Platform on AWS, or Claude Models on Google Cloud (Anthropic managed), giving each group a workspace of its own does the job, because on those platforms ZDR is applied per workspace.